Where in the Claude Console does a private connection get made? A developer at a beekeeping supply shop has hive-kit stock tools on a back-room server and has been clicking through menus without finding it.

She needs the MCP tunnels page. MCP tunnels, in research preview on Claude Platform, let Claude call a private MCP server. For the quickstart setup she does this:

1. Open `platform.claude.com/workspaces/default/resources/mcp-tunnels`.
2. Pick the intended workspace in the sidebar's workspace picker. This matters because each tunnel belongs to one workspace.
3. Click **New tunnel** and enter a name.
4. Keep **Set up programmatic access** switched off.

The last option stays off because the quickstart provisions credentials manually: she will copy the tunnel's domain and token herself and upload her own CA certificate.